At a hedge fund, the head of security hears of a vendor that sends automated investigators after attackers. He asks who runs the company and whether organizations like his use it. The vendor is Outtake, an AI cybersecurity platform founded in 2023. Its founder and CEO is Alex Dhillon, formerly of Palantir's moonshot team.

According to Anthropic's July 22, 2026 profile of the company, Outtake uses fleets of AI agents to autonomously detect, investigate, and dismantle threats aimed at its customers. Those threats range from cloned login pages to entire adversarial networks. On the security head's second question, the profile lists leading AI labs, major hedge funds, and US federal agencies among Outtake's customers, so firms in his line of business are one of the three groups it names.